**Q: I've been burned by generated spreadsheets full of pasted numbers. My understanding is that Anthropic's dcf-model skill forbids computing results in Python and writing them in as values. True?**

True. The `dcf-model` skill in the `anthropics/financial-services` repository labels its "formulas over hardcodes" rule non-negotiable. Each projection, margin, discount factor, present value and sensitivity cell in the Discounted Cash Flow model has to be a live Excel formula. Its openpyxl example shows the difference:

```python
ws["D20"] = "=D19*(1+$B$8)"      # correct
ws["D20"] = calculated_revenue   # wrong
```

The stated purpose is that the model must flex when the user changes an assumption. The skill instructs Claude to stop if it catches itself computing something in Python and writing the result.